**Q: First time doing this. Claude drew a map of my papers in the chat, and I want more detail on one of the disagreements. Is it just a static picture? I'm worried about losing the overview.**

You can click it, and the overview stays. Clicking any element in Claude's inline literature map makes Claude expand that element: the map remains in place and the detail opens beneath it. A tension line, which marks a disagreement between two camps, can show which papers are in it. From there you can ask a follow-up, such as: "Walk me through the assessment-vs-surveillance tension — which specific claims does the critical camp push back on, and do the analytics papers engage or talk past it?"